Transcripts confirming that Claude now does what a new instruction asked are evidence about behavior, not about spending. The gap between the two showed up in one measurement of a Claude app: the forecast behavior change arrived in full, yet the cost comparison ended in a tie. What the change saved was offset by the tokens that the instruction added to each request. The edit in question was a standing directive of 650 characters, and the offsetting quantity was its per-request token mass.